Asking a quick question and producing a deliverable with a full analysis mark the two ends of the range of work that Anthropic says will live in one place once Chat and Cowork come together. In its on-demand webinar for admins and security teams, Anthropic calls that combined place unified Claude.